An archived Claude Managed Agents session cannot accept another message. For that reason the road trip planner quickstart shows an empty trip after a teardown: the cookie pointed at an archived session and a new one was created, which is expected behavior. The stream, chat and stop button answer 403 when the cookie (`roadtrip_planner_session_id`) refers to an archived session or to one this app's planner didn't create. A page reload gets a new session from `/api/session`.